**No bucket, Google managed, Claude Opus 5.6. Can I still get ZDR?**

You can if you're an eligible customer. On Claude Models on Google Cloud (Google managed), eligible customers can qualify for Zero Data Retention (ZDR) on Claude Opus 5.6 without a bucket. Adding one does not settle the question, because on that platform Enterprise Frontier Safeguards (EFS), the beta offering that normally sends encrypted Sealed Safety Data to storage you own, might not write Claude Opus 5.6 data to your bucket. With or without a bucket, ask your Anthropic account team to confirm ZDR for this model before you rely on it. Unless your organization qualifies for ZDR, Claude Opus 5.6 requires 30-day data retention.